**Review comments on a draft internal summary of a Claude Enterprise MCP tunnel**

A colleague wrote four sentences to describe the team's MCP tunnel, the stack that connects outward to Anthropic and reaches the team's MCP servers through its proxy, `mcp-proxy`. Each sentence needed a change.

> "With the tunnel running, our MCP servers are fully protected."

This overstates it. The security model for MCP tunnels in Claude Enterprise has two sides: what a tunnel protects and what remains. Please describe both. One concrete exposure belongs here if it matches our network: a forward proxy that intercepts TLS and inspects all connections can read both tokens and send its own requests to our MCP servers.

> "The credentials are issued once and last indefinitely."

Incorrect. Each credential has a defined lifetime, so tokens and certificates need expiry tracking. Add that maximums apply to tunnels too, so readers don't assume unlimited capacity.

> "A CA we don't use has to stay around."

It doesn't. Revoking an unused CA (certificate authority) is one of the setup repairs. Reword this as an action that we can take.

> "There is nothing to configure after install."

The stack has configuration in two forms, proxy settings and chart values. Mention both, and say who on the team owns them. Our routes determine how `mcp-proxy` reaches each MCP server at runtime, including the port and protocol, so a route change can call for a firewall change as well.

Requested before approval: rewrite all four sentences and state whether our forward proxy exempts the tunnel client or inspects all connections.